A chat transcript that survives a dev server restart and a page reload usually suggests a database behind it, but a Claude Managed Agents session can hold that history itself. Conversations for a sidebar come from `sessions.list()`, past chats are rebuilt by replaying `sessions.events.list()`, and new events pass through the same reducer as they arrive. Adding a table "just to remember the conversations" would re-implement what the session already is. This design, with no message store or in-memory transcript either, belongs to the assistant-ui quickstart under `managed-agents/assistant-ui` in anthropics/claude-quickstarts on GitHub.